Many organizations learn only in the middle of an incident that their current policies offer inadequate guidance for agentic systems, Anthropic says. Deciding when and how an organization uses AI is the job of governance policies, which is a different job from enforcing security, the role of technical controls. Anthropic draws this distinction under the heading of AI governance policies in its guide "Zero Trust for AI agents."